"Just tell me yes or no: can we get a patent on it?" A startup founder asks this after every screen on her sensor design comes back clear, and she wants a single word for her board slides.

Claude, running the invention-intake skill from the ip-legal plugin in Anthropic's claude-for-legal repository, is instructed never to say "patentable." The closest wording allowed is "passes the initial screen, warrants further investigation." The reason is that patentability is a conclusion a registered practitioner reaches after a prior-art search and claim construction, and this skill is a first-pass screen by a non-specialist. The founder can get a PURSUE verdict, which means a search and attorney review are warranted. The answer to her yes-or-no question has to come from a registered patent attorney or agent once that work is done.